How a material contracts schedule should look is settled by the other schedules in the draft purchase agreement, which it should match. A numbered list or a table is usual, at times split into sub-parts by contract type. One template follows the structure of the agreement's definition, with sub-part headings like these:

```markdown
### (a) Customer Contracts
### (b) Supplier Contracts
### (c) Real Property
```

Under a heading, an entry states the agreement title, date, parties and VDR (virtual data room) path. The guidance and template belong to material-contract-schedule, a skill in the corporate-legal plugin of Anthropic's claude-for-legal repository.